**Questions and answers on building a diff review playground**

*What kind of artifact is being built?*
The playground plugin in anthropics/claude-plugins-official produces self-contained, single-file HTML explorers called playgrounds. Each has controls on one side, a live preview on the other and a prompt output with a copy button, so the generated prompt can go back into Claude. The skill's diff review template adapts this to code diffs.

*How are comments tracked?*
Every diff line gets a unique identifier, and an object maps identifiers to text:

```javascript
const comments = {}; // { lineId: commentText }
```

The template's `selectLine` function clears the earlier selection and closes the open comment box before it selects the new line and activates that line's box.

*What feedback does the user see?*
The template lists a "Click to comment" hover tooltip, a 💬 badge on lines with saved comments, a "Copied to clipboard!" toast on copy, and editing of previously saved comments.

*Which page colors apply?*
Both themes are called for. Light mode pairs background #f6f8fa with text #1f2328, and its file cards are #ffffff with border #d0d7de. Dark mode pairs #0d1117 with #c9d1d9, and its cards are #161b22 with border #30363d.

*How do line types look?*
A `context` line is transparent with default text and a space prefix. An `addition` line takes `+`, a green tint (#dafbe1 light, rgba(46,160,67,0.15) dark) and green text (#1a7f37 light, #7ee787 dark). A `deletion` line takes `-`, a red tint (#ffebe9 light, rgba(248,81,73,0.15) dark) and red text (#cf222e light, #f85149 dark). A `hunk-header` takes `@@`, with blue tint #ddf4ff and blue text #0969da in light mode.